`poller()` and `worker().handle_item()`, both under `client.beta.environments.work` in the Python SDK, combine to drain a work queue from a webhook handler in Claude Managed Agents (beta). The poller yields each claimed work item from the self-hosted environment through `async for`. The loop body awaits `handle_item()` with the item's ID, the session ID from `work.data.id`, and the per-session secret from `work.secret`.

```python
async for work in client.beta.environments.work.poller(
    environment_id=environment_id,
    environment_key=environment_key,
    block_ms=None,
    reclaim_older_than_ms=2000,
    drain=True,
    auto_stop=False,
):
    await client.beta.environments.work.worker(workdir="/workspace").handle_item(
        work_id=work.id,
        environment_id=environment_id,
        session_id=work.data.id,
        environment_key=environment_key,
        work_secret=work.secret,
    )
```